Who attended a past Zoom meeting, what its poll results were and what came up in its Q&A can be retrieved through Get past meeting participants, List past meeting's poll results and List past meetings' Q&A. Get past meeting details and List past meeting instances round out the past-meeting APIs. In Zoom's classic OAuth scopes, as listed by the Zoom plugin for Claude, all five are associated with `meeting:read` for the user's own meetings and with `meeting:read:admin` for all user meetings.